An agent that relies on custom tools can't be served by the `ant` CLI worker in self-hosted Claude Managed Agents (beta). The same goes for a deployment that should start from a webhook, or one that needs memory store sync changed from its defaults. All three requirements are met, alongside always-on polling and one sandbox per session, by an SDK worker, available in Python, TypeScript or Go.